Priya leads a mobile team whose company pays for Claude through its Google Cloud project. She wants to steer a running coding session remotely, and a teammate wants to reuse the tool connections he set up on claude.ai. Neither works on their setup.

The team runs Claude Code with Claude Models on Google Cloud (Anthropic managed), the Claude API that Anthropic runs and that customers reach through a Google Cloud project. With this provider, the unavailable features include:

* Fast mode in the Code tab of Claude Desktop
* Remote Control and cloud sessions
* MCP connectors from claude.ai
* Channels
* The `/design-sync` and `/import` commands
* Server-managed settings

The list is not complete. Before planning a workflow around any other feature, Priya should open the feature availability summary and select the **Google Cloud (Anthropic managed)** tab, which shows further features that are unavailable or only partially supported.